A site reliability engineer inherits a script that calls the Admin API endpoints at `/v1/organizations/tunnels`. She has heard that something newer replaces them and wants to know whether the script will keep working and what the move involves.

The replacement is the Tunnels API in the Claude API beta. It supersedes those Admin API endpoints, which remain available during a migration window, so her script's calls are still served during that period.

Creating a tunnel in the new API uses Create Tunnel, and the Tunnels API requires a beta header:

```
POST /v1/tunnels
anthropic-beta: mcp-tunnels-2026-06-22
```

One warning shapes her planning. The Tunnels API is in research preview and may change without a deprecation period. When she rewrites the script, she adds the `anthropic-beta: mcp-tunnels-2026-06-22` header to its Tunnels API requests and records that warning for her team.